For Claude Sonnet 4.5, retirement status depends on the kind of platform. On Anthropic-operated platforms the model is retired. On partner-operated platforms the schedule belongs to the partner, so Anthropic's retirement of the model does not settle what a given partner does. The retirement date and the recommended replacement for Claude Sonnet 4.5 are listed on Anthropic's Model deprecations page.